After adding a "show banned users" filter, a developer of a study group chat app gets a `400` from the Claude API. Fetching one user profile works, but the JSON says nothing about bans or restrictions.

Both symptoms point to a header in the app's shared HTTP client:

```
anthropic-beta: user-profiles-2026-09-04
```

When a request's `anthropic-beta` header has `user-profiles-2026-09-04` or an earlier user profiles beta, responses leave out `enforcement_status` and `enforcement_actions`. Those two fields report whether Anthropic has restricted or banned a profile and which actions are open. In the same kind of request, the `enforcement_status[]` list filter returns a `400`.

The fix is to remove that beta from the requests, and the fields then appear. A handler for the user profile events of organization webhooks (beta, with delivery not live) reads the same fields, so its profile requests should omit the old beta too.